`allowedAdminConsoleOrgUUIDs` is the managed setting (Claude Code v2.1.336 or later) that names the Enterprise Admin Console organizations whose settings a machine accepts at sign-in. It is the key to set when developers in the listed organizations authenticate with `ANTHROPIC_API_KEY`, `ANTHROPIC_AUTH_TOKEN`, or `apiKeyHelper`. In that case administrators should also remove `forceLoginOrgUUID` and `forceLoginMethod`, because those two settings block such credentials.